An operations lead at a logistics firm had tried a fully independent AI agent on routine work and watched it stumble. He assumed the fix was a smarter model, and that involving his team would only slow the agent down.

Arnab Bose, Chief Product Officer at Asana, argued against that view in Anthropic's Q&A about Asana AI Teammates. The market assumes collaboration is a constraint on autonomy, he said, and "We think that's backwards." Asana has seen autonomous agents struggle with work-related tasks "not because the models aren't smart enough, but because the agents lack the context to execute well." On Bose's account, the operations lead's agent was likely missing context rather than intelligence. Bose's conclusion was that "Collaboration is what makes real autonomy possible."